`ClaudeAgentOptions.skills`, the option that enables skills in the Claude Agent SDK for Python, gained name validation as a breaking change in version 0.2.129. From that release, a skill name raised `ValueError` at connect time if it contained parentheses, commas, control characters, wildcards (`*`, `:*`), a leading `/`, surrounding whitespace or surrogate code points. Before the change, a name with leading whitespace or a leading `/` built a rule that could never match, so the skill was silently disabled.

```python
# Raises ValueError at connect time from 0.2.129: leading "/"
options = ClaudeAgentOptions(skills=["/my-skill"])
```